**`OTEL_LOG_MANAGED_SETTINGS` in Claude Code**

`OTEL_LOG_MANAGED_SETTINGS=1` adds two things to the managed settings resolved events in Claude Code's OpenTelemetry output: the managed settings in redacted form, and a SHA-256 digest computed from the settings before redaction. It is disabled by default and requires Claude Code v2.1.274 or later. Placing the value in project or local settings doesn't turn it on.

```bash
export OTEL_LOG_MANAGED_SETTINGS=1
```